**`attributed_list_price`** is the list-price, or rate-card, value of the member requests attributed to a skill. It appears in the Claude API's beta Get Skill Usage endpoint, `GET /v1/organizations/analytics/skills`, which serves Claude Enterprise organizations with a `read:analytics` key. The field reflects usage value regardless of how the usage was funded, so seat-covered usage counts, unlike in `estimated_overage_spend`. The amount is undiscounted and does not tie to billed spend or to the organization's spend reporting. It draws on Claude Code, Cowork and Office Agent requests only.